For a terminal text adventure game, a developer wants the narrator's words to appear on screen as Claude writes them. Her C# loop already receives events from the Claude API, but they come in several kinds, and she needs to pull out just the narration.

The Claude API C# SDK does this with two checks on each `RawMessageStreamEvent`. First, `TryPickContentBlockDelta` tests whether the event is a content block delta, meaning a partial update to a piece of the reply's content. Second, `delta.Delta.TryPickText` tests whether that update is text. When both succeed, `text.Text` holds the new fragment, and `Console.Write` prints it. Events that fail either check are skipped.

```csharp
await foreach (RawMessageStreamEvent streamEvent in client.Messages.CreateStreaming(parameters))
{
    if (streamEvent.TryPickContentBlockDelta(out var delta) &&
        delta.Delta.TryPickText(out var text))
    {
        Console.Write(text.Text);
    }
}
```